Before an expansion plan is built, three groups of answers are needed. The expansion: which country, what roles, how many hires over the next 12 months, and when the first person starts. Current state: an existing local entity, prior or considered use of an employer of record (EOR), whether tax or finance is looped in, and outside employment counsel in the country. Strategic context: long-term commitment or market test, and the executive sponsor deciding the structure. Claude asks these in one block and waits, as Step 1 of the `international-expansion` skill in Anthropic's claude-for-legal employment-legal plugin directs.